Suppose a support engineer posts a code sketch in an issue thread for Anthropic's claude-tag-plugins project. He means it only as an illustration of a bug and does not want it treated as something he has handed over. How does he make that clear?

The project's Individual Contributor License Agreement (CLA) v2.2 defines "submitted" broadly. It covers any form of electronic, verbal, or written communication sent to Anthropic or its representatives. Examples include electronic mailing lists, source code control systems, and issue tracking systems managed by, or on behalf of, Anthropic for discussing and improving the Work, meaning the products Anthropic owns or manages. An issue comment can therefore count.

The definition has one exclusion: communication that he conspicuously marks, or otherwise designates in writing, as "Not a Contribution." He can place those words prominently on his sketch.